**The plugin disappeared in one project but not another**

Hana, a data analyst, learned that her team had retired a Claude Code plugin. It vanished when she opened her forecasting project, but the settings of her reporting repository still include it, and an IT-deployed plugin that was also retired keeps loading.

This matches how `forceRemoveDeletedPlugins` works when a marketplace operator enables it in `marketplace.json`. At session start, Claude Code uninstalls newly removed plugins at user scope. Project-scope and local-scope installs are uninstalled only for the folder the session started in, which explains why the reporting repository was untouched by a session started elsewhere. Any plugin installed only through managed settings is left in place, which accounts for the IT-deployed one.

To see what was taken away, Hana runs `/plugin` in Claude Code and opens the **Installed** tab. Each plugin that Claude Code uninstalled appears there under **Needs attention**.